**Is Claude citing sloppily, or is my evaluation wrong?**

*Our grader flags a search result citation whenever `cited_text` contains facts absent from the answer sentence. It flags plenty.*

The grader's assumption is off. In a Messages API citation to a `search_result` block, `cited_text` returns the entire slice of text blocks that was cited, including parts the sentence never used.

Say you send `claude-opus-5-6` a result with one block that covers two topics:

```text
All API requests must include an API key in the Authorization header. Keys can be generated from the dashboard. Rate limits: 1000 requests per hour for standard tier, 10000 for premium.
```

An answer sentence that discusses only API keys and cites this block gets the rate-limit text in `cited_text` as well, since whole blocks are cited. Check whether the sentence is supported by the cited text, and put separate topics in separate blocks for tighter quotes.